**Q: If Claude validates the form my MCP server sends, do I still need server-side validation? Also, can I nest an address object inside the form schema?**

Validate every answer on your server anyway. For elicitation forms (input requests that Claude builds from your schema) on Model Context Protocol (MCP) specification version 2026-07-28, Claude in a chat conversation checks `required`, lengths, ranges, item counts, choices, and string formats before it sends an answer. Your server should still check what arrives.

Avoid the nested object. Claude can refuse a form containing a type or string format that the MCP specification doesn't allow, nested objects included, and the tool call can then fail. Stick to the field types that the specification allows, such as separate fields for street and city.